**Questions and answers on the pitch-deck skill's Content Mapping Reference**

These answers describe the guidance in `slide-templates.md`, a reference file for the pitch-deck skill of the Pitch Agent plugin in Anthropic's anthropics/financial-services repository.

*Which style details does Claude observe in a template?*
Five are named, on the premise that each template has its own style. They are the color scheme for headers, backgrounds and accents; the fonts and sizes already in place; box styling such as sidebars, borders or shading; the bullet symbols; and the alignment of parallel sections.

*What happens if the template asks for a number that the gathered data does not contain?*
That case is called missing data. Claude is told to flag it for the user or to search for additional sources, and to do so before populating the template.

*And if there is more data than the template has room for?*
Data with no place in the template counts as extra data. The fix is to confirm whether it should be left out or whether the template needs adjusting.

*Is data in the wrong format discarded?*
No. A format mismatch is resolved by transforming the data into the format that the template requires.

*How is a market sizing or TAM (total addressable market) slide verified?*
Claude compares all figures with the original documents and confirms that the consensus was properly calculated, not just copied from one source. It also checks that every figure uses consistent projection years, and it manually verifies projections based on CAGR (compound annual growth rate) with the CAGR formula to see that they match.